**Decision guide: which ICD-10 connector tool fits the question**

Claude's ICD-10 connector (ICD-10 Codes) covers the 2026 ICD-10-CM diagnosis codes and ICD-10-PCS inpatient procedure codes through six tools. The right one depends on what you already have.

**You have a description, or the beginning of a code.** `search_codes` finds diagnosis or procedure codes by description ("myocardial infarction"), by exact code, or by prefix ("E11" for Type 2 diabetes, "0DT" for gastrointestinal resection procedures). By default, description searches return only HIPAA-valid codes and leave out category headers, which are grouping codes that cannot be billed.

**You have the exact code and want its details.** `lookup_code` takes a known code such as "E11.65" or "0DTJ4ZZ" and returns its short description, long description and HIPAA transaction validity status.

**You want a whole family with its structure.** `get_hierarchy` retrieves the full tree under a category prefix, with parent-child relationships and complication progressions. The prefix "E11" returns all 117 Type 2 diabetes codes.

**You want to browse diagnoses from the top down.** `get_by_category` navigates diagnosis codes by chapter, given as a single letter ("E" for Endocrine diseases), or by 3-character category ("E11" for Type 2 Diabetes).

**You want procedures for one anatomical system.** `get_by_body_system` retrieves ICD-10-PCS codes using the body system character, usually the second character of the code: "0" for Central Nervous System, "D" for Gastrointestinal.

**You need to know whether a code can be billed.** The remaining tool is `validate_code`, which checks existence and HIPAA validity.

The two browsing tools cover different code sets, so use `get_by_category` for diagnoses and `get_by_body_system` for procedures.